Scores for an amateur bowling league are tallied by a TypeScript bot. Its developer wants Claude to call a function that adds two frame scores, and he does not want a schema library in the project.

The Anthropic TypeScript SDK's tool runner, a beta feature that executes tools for Claude, offers `betaTool()` for this case. It builds a tool from plain JSON Schema, with no Zod. The trade-off is that Claude's generated input is not checked at runtime, so any checks belong inside `run`:

```typescript
import { betaTool } from "@anthropic-ai/sdk/helpers/beta/json-schema";

const addFrames = betaTool({
  name: "add_frames",
  description: "Add two frame scores",
  inputSchema: {
    type: "object",
    properties: {
      a: { type: "number", description: "First frame score" },
      b: { type: "number", description: "Second frame score" }
    },
    required: ["a", "b"]
  },
  run: async (input) => {
    if (typeof input.a !== "number" || typeof input.b !== "number") {
      return "Both scores must be numbers.";
    }
    return String(input.a + input.b);
  }
});
```